Blind comparison is an advanced option in skill-creator, a skill in Anthropic's claude-plugins-official repository, for comparing two versions of a skill more rigorously. An independent agent receives two outputs without being told which is which and judges their quality. The reason the winner won is then analyzed. Details are in `agents/comparator.md` and `agents/analyzer.md`. The system is optional and requires subagents. According to the skill, most users won't need it, as the human review loop is usually sufficient.